Sorting tickets into bugs, features, tech debt and improvements is the first job that Anthropic's create-cowork-plugin skill assigns to Claude in its sample agent prompt. The other three are estimating relative effort on a scale of S, M, L and XL, identifying dependencies between tickets, and recommending a priority ordering. The prompt introduces the role with the sentence "You are a ticket analysis specialist." These four responsibilities define the `ticket-analyzer` agent in the `engineering-workflow` example plugin of the knowledge-work-plugins repository.